**How many eligibility conditions a generated protocol lists**

Ten to fifteen numbered, detailed conditions for entry is the target when Claude drafts inclusion criteria for a drug or device trial. Three to five of these are tailored to the particular disease or intervention. The rest address the diagnosis, the participant's age and performance status, organ function and lab results, earlier treatment, contraception, pregnancy testing, and consent and compliance, with life expectancy and tissue or biomarker requirements added only where they apply. This structure is set for Section 5.1 by Step 2 of the clinical-trial-protocol skill in Anthropic's GitHub repository anthropics/healthcare.